An HR coordinator, Beatriz, runs a small test. She types "relocation policy" into SharePoint's search box and the document appears at the top. She asks Claude for the same file by its exact name and site, and Claude comes up empty. The file has been in SharePoint for months, so it isn't a fresh upload still waiting to be indexed.

Claude searches SharePoint through the Microsoft 365 connector, using a work or school account. When SharePoint's own search locates a document that the connector misses, the case goes to the organization's Microsoft 365 administrator. Beatriz should ask that administrator to read "Claude doesn't find files that SharePoint search finds" in the Claude help center, at https://support.claude.com/en/articles/12542951-set-up-the-microsoft-365-connector#h_cfbc8cb240. She sends the link along with the filename and a note about her test.